A nonprofit whose processes cause recurring frustration can have Claude convert those pain points into an organized plan for fixing them. Working in Claude.ai, staff spell out the challenge and then design AI-powered solutions meant to free up hours and let the team handle more. Claude Academy teaches this as an Operations use case of roughly 15 minutes, titled "Workflow improvement planner."